An IT administrator, Joanne, turned on typo marking in the Claude Code prompt for her whole organization through managed settings. One analyst reports that it never works on his laptop, and Joanne has been guessing at causes over chat.

Claude Code's debug log records what happened to the spell checker, the aspell, hunspell, or ispell program that does the checking. With spell checking on, the analyst starts a debug session and types a word:

```bash
claude --debug
```

He then opens `~/.claude/debug/<session-id>.txt` and looks for the lines marked `[spellcheck]`. One of them names the program Claude Code started, or lists the programs it looked for and didn't find. Later lines say why it stopped. From those lines Joanne can tell whether the laptop lacks a checker, the checker failed twice in a row, or it answered too slowly three times.